**Q: I've worked with aggregated datasets, and tiny groups are where they leak. What stops Anthropic's Clio from producing a result that points at a handful of customers?**

Clio applies multiple privacy safeguards when Anthropic uses it for research or for aggregate analysis of product usage. Two of them are named. Minimum aggregation thresholds set a floor on how aggregated a result must be, and automated verification checks the results. The safeguards exist to ensure that results reveal nothing about individuals, and also nothing about small groups of customers, which is the case you raise. Keep the scope in mind: this covers Clio's research and aggregate-usage runs. Anthropic's safety-focused version of Clio is different, because its results can be linked back to individual accounts under strict access controls.